Every evening, an analytics engineer at a publisher submits a pile of queries whose answers nobody reads until morning. He would rather they not use up the allowance for simultaneous queries that his colleagues depend on.

The setting he needs is `priority` in the BigQuery query job configuration. The bigquery-api skill in claude-tag-plugins describes two values. `INTERACTIVE` is the default, and it counts against the concurrent-query limit. `BATCH` jobs are queued and have no concurrency limit, but they may wait.

Since a delay costs him nothing overnight, he submits the evening jobs through `jobs.insert` as batch:

```json
{"configuration": {"query": {"query": "SELECT ...", "useLegacySql": false, "priority": "BATCH"}}}
```

A job that omits `priority` runs as `INTERACTIVE`, so he has to set the value explicitly.